**A peer sender's permission class and agent ID (TypeScript Agent SDK)**

To apply its inbound controls, a receiving Claude Code session looks at the permission class of the session that sent the message, which is `bypass` or `prompting`. The TypeScript Agent SDK carries that class, from v0.3.234, in the `peer` origin's `fromMode` field. A different question is which agent ID belongs to the sender. Claude Code supplies that ID itself, but not when the message comes from another of your sessions (a cross-session peer), where the value is missing. The field holding it is `senderTaskId`.